The `reason` field of an `input_transformations` entry explains why a replayed thinking block failed a check in the Claude Messages API (beta header `thinking-binding-controls-2026-08-01`). `prefix_binding_mismatch` means your conversation history changed. `model_binding_mismatch` means the conversation switched to a model that cannot read the block, which is not a bug in your code. `organization_binding_mismatch` means that a block from Claude Fable 5.2, Claude Mythos 5.2, Opus 5.6, Sonnet 5.5+ or Claude Haiku 5.5 was sent by another account.